**The `max_iterations_reached` verdict**

`max_iterations_reached` is a value of `result` on the `span.outcome_evaluation_end` event, which marks the completion of an outcome evaluation cycle in Claude Managed Agents on Amazon Bedrock (beta). It means the evaluation budget was exhausted with criteria still unmet. One final acknowledgment turn follows before the session goes idle, but no further evaluation runs, which makes the verdict terminal.